# Design note: hidden comments and what the Security posture page records

The Security posture page in claude.ai stores attestations, the values that members save on controls, along with their comments. A comment can exist that nobody in the organization is able to see. Some organizations cannot save comments because of their data-handling settings, and a comment that predates those settings stays stored but hidden. The page does not show it, the report downloaded from the page does not show it, and the Compliance API does not make it readable.

## Saving

Because a save might delete a comment hidden from the member, the page refuses such saves on purpose. Keeping the value unchanged does not help: a renewal with the same value is refused just as a new value is. When a save is refused over a hidden or unloadable comment, the attestation stays unchanged and the Activity Feed gets no activity for the attempt.

## Clearing

Clearing removes the comment permanently, and the page asks for confirmation. The confirmation is not a dependable sign of whether a comment exists. When the organization cannot see the comment, the confirmation normally says nothing about it. When a comment failed to load, the confirmation normally includes "Clearing also deletes any comment that couldn't be loaded." (with "reason" for an accepted risk on an automatic or information-only control).

## What the Activity Feed shows

| Event | Activity recorded |
| --- | --- |
| Save refused over a hidden or unloadable comment | None |
| Attestation cleared | The clear, with no indication that a comment was deleted |

A person reviewing the feed therefore cannot count these refused attempts from it, and cannot learn from a clear activity whether a comment was lost.